**Claude Models on Google Cloud (Google managed): prefix check error by project**

Claude Models on Google Cloud (Google managed) decides by project whether a failed prefix check returns a 400 error on Claude Fable 5.1, Claude Opus 5.5, Claude Sonnet 5.5, and Claude Haiku 5.5. A failure means that `system`, `tools`, earlier messages, or the order of thinking changed ahead of a resent thinking block. When `prefix_mismatch_behavior` (beta) is unset, projects that first used any Claude model there on or after August 31, 2026 get the error. Projects with an earlier first use can get either the error or no error.